The `for this session` form of the retention overrides 503 comes from the Compliance API retrieve and messages endpoints for local sessions (sessions run on users' machines). Handle it per session. Skip that session ID, continue with the rest of the export, and retry the session on a later run. When you return to it, restart its messages walk without `page`, because messages page cursors expire 24 hours after the walk's first page.